A terminal tool that writes database migration notes opens the browser for sign-in and waits for the reply on `[::1]`. Its author can't add a DNS record for a loopback address and wonders whether that blocks customers from paying for their own Claude usage.

It doesn't. In Linked billing, part of the Claude Platform OAuth beta, redirect URIs on `localhost`, `127.0.0.1`, or `[::1]` count as local. They don't have to be on the homepage's domain, and the Claude Console doesn't check them for domain proof when a live app changes. One catch remains for later releases: editing a local redirect URI on a live app still sends the app to review, which limits new connections to test users until Anthropic approves the change. An organization with invoiced billing has no such review.